A long manual pasted into every Claude API prompt adds tokens to each request, even when a call needs only part of it. Letting the model retrieve it on demand lowers that cost, with a risk. In the August 2026 Claude Cookbook cost-optimization guide, Sonnet at medium effort scored 9/10 instead of 10/10 once its manual sat behind a `read_manual` tool. Leave the document inline if calls use most of it or if eval misses trace to rules needing a lookup; otherwise put it behind a tool or skill.